A cleanup rule such as "skip any block with an empty string" does damage in code that relays Claude API responses. Callers using Claude models with preserved thinking resend the full `content` array of every assistant turn in its original order, which they can't do if a proxy has already removed part of it. The blocks that this rule would catch still carry encrypted reasoning in their `signature`. They are thinking blocks whose text is empty, and they need to reach the caller.